**Finding controls whose attestation has lapsed**

To list controls that were attested but are now rated as if nobody had attested, look for an attestation object that is present and out of effect. This Python filter runs on `posture`, the parsed Security posture response of the Claude Compliance API:

```python
lapsed = [
    c["id"] for c in posture["controls"]
    if c["attestation"] is not None
    and c["attestation"]["state"] not in ("in_force", None)
]
```

The list is incomplete by design. Lapsed attestations of kinds that the response omits, such as Failed ones, come back as `null` and have no `state` to test.